**If my organization has zero data retention, is every call to `/v1/messages` on the Claude API covered?**

No, the endpoint alone doesn't decide it. Under legacy zero data retention (Legacy ZDR), Anthropic does not store your prompts or responses at rest after the API response is returned, except where needed to comply with law or combat misuse. The arrangement applies to the Claude Messages API and the Token Counting API, but only for features that Anthropic's feature eligibility table lists as eligible. Some features run through `/v1/messages` and are still marked "No" in that table. Code execution is one of them, so it isn't covered even though it uses the Messages endpoint. Look up each feature you rely on in the table.